**Writing a report without a shell**

The threat-modeling agent must read C code and save `THREAT_MODEL.md`, while its engagement context states: "The target is read-only source (no execution)." Shell access is withheld by naming the shell tool in a deny list, and file work is enabled by allowing three built-in tools and accepting edits. In the Claude Cookbook vulnerability detection agent from April 22, 2026, which uses the Python Claude Agent SDK, the matching `ClaudeAgentOptions` arguments are `disallowed_tools=["Bash"]`, `allowed_tools=["Read", "Write", "Edit"]` and `permission_mode="acceptEdits"`.